Varsha Mahadevan, a Senior Engineering Manager, is quoted on Anthropic's customer support solutions page about what Claude could do for Coinbase. The statement is an expectation about the future: "We think Claude will help Coinbase build solutions for different customer segments and bring a billion customers to the crypto economy." It sits among testimonials from customer experience teams.